Elena has built a Mac utility and wants Claude to start it from its Dock icon and then click a file lying on the desktop. She approved her own app when asked, yet the Dock and the desktop remain out of Claude's reach.

With computer use in the Claude Code CLI, Claude controls only the apps approved for the session, and clicking the desktop, the Dock or a Finder window requires approval of Finder. When the terminal prompt lists Finder, Elena chooses **Allow for this session**. The prompt attaches a warning to Finder because of its broad reach: "Can open, change, or delete any file, and run apps and scripts". If she doesn't want to grant that much, she chooses **Deny**, and Claude doesn't get to click those three places. The CLI feature runs on macOS 14 or later in interactive sessions.